`max_tokens` on a Claude Sonnet 5.5 structured outputs request has to cover both the thinking and the JSON, yet it should not exceed what one attempt is worth to you. At `low` and `medium` effort the model occasionally continues thinking until it hits that limit, something that almost never happens at `high` or above. A response that ends with `stop_reason` equal to `"max_tokens"` is a failure to be retried, even when the text it holds is valid JSON.